The migration guide for version 2 of the Anthropic Ruby SDK explains how to upgrade to that version. It is published in the Claude API docs. The SDK's own repository, anthropics/anthropic-sdk-ruby, does not list the upgrade steps itself: its migration page is a single sentence that sends readers to the guide in the Claude API docs. Developers moving a Ruby project to version 2 of the SDK should follow that guide.